`inference_data_privacy` is set on Admin API workspace requests such as those that attach or detach customer-owned storage, the Enterprise Frontier Safeguards (EFS, beta) feature that keeps Sealed Safety Data in your own bucket. For a workspace request that sets it, the Anthropic SDKs (Python, TypeScript, C#, Go, Java, PHP, Ruby, Rust) don't add the EFS beta header. You pass `efs-2026-10-01` to the SDK yourself, although External Storage requests get that header automatically.